**Authenticating a batch request with AWS credentials**

An access key ID, a secret access key and a session token are the credentials in the example curl request that creates a Message Batch on Claude Platform on AWS; no `$ANTHROPIC_API_KEY` appears in it. The first two are joined with a colon in `--user "$AWS_ACCESS_KEY_ID:$AWS_SECRET_ACCESS_KEY"`. The token travels separately as `-H "x-amz-security-token: $AWS_SESSION_TOKEN"`. Curl then signs the request because of the option `--aws-sigv4 "aws:amz:$AWS_REGION:aws-external-anthropic"`, which selects the signing scheme called AWS SigV4.